Dana, a financial analyst, wants each analysis her agent writes to open with a short overview and close with actions her director can take. She is unsure how to lay this out in her Agent Skill, the `SKILL.md` instruction file her agent follows.

An output template does the job, because agents match concrete structures more reliably than prose descriptions. It goes under its own heading, with one line of instruction and a markdown block of placeholders:

````markdown
## Report structure

Use this template, adapting sections as needed for the specific analysis:

```markdown
# [Analysis Title]

## Executive summary
[One-paragraph overview of key findings]

## Key findings
- Finding 1 with supporting data
- Finding 2 with supporting data

## Recommendations
1. Specific actionable recommendation
2. Specific actionable recommendation
```
````

Findings are bullets backed by data, and recommendations are numbered. The instruction line lets the agent adapt sections to the analysis at hand.